**Two flows and two platforms to check after bumping the Zoom Meeting SDK**

Joining a meeting and starting one as host are listed as two flows, and each needs another round of testing once the Zoom Meeting SDK version in a React Native app has been raised. Android and iOS also get individual treatment, with the platform-specific flags validated for each on its own. These instructions on the join flow, the host-start flow and the flags are part of the version drift guidance in the Zoom plugin, a partner-built Claude plugin published in Anthropic's knowledge-work-plugins GitHub repository.